The `approval-gates.md` file of Claude for Manufacturing separates computing a figure from applying a fix. Its example concerns joining records under a normalization. Counting how many records would join under that normalization needs no approval, since it only produces a number. Actually joining the records does need approval. The file lists this distinction among the things its approval rules do not change.